Hannah is the tech lead for a museum's audio-guide app. Her team's coding agent has started formatting files differently, and she wants to know which instruction changed, who changed it and whether anyone agreed. So far she has been asking around in chat.

With Claude Code, the answer lies in keeping those instructions in CLAUDE.md, the file Claude reads at the start of every session, checked into Git at the repo root. Because the file is version controlled, the instructions the agent works to are reviewable and auditable. Team conventions are applied through the file, changes to it are logged in Git history, and code owners approve those changes in PR review. Hannah can open the Git history of CLAUDE.md to find the edit and its author. The next proposed change to a convention arrives as a pull request for a code owner to approve.